On a CMM, an inspector measures mounting holes that are out of position, and he needs to record which rule they break so that a colleague can find it on the customer's drawing. In the claude-for-manufacturing plugin (GitHub repository anthropics/claude-plugins-official), the contract for the nonconformance report, or NCR, shows how in its made-up sample record:

```yaml
requirement_cited:
  source: "customer drawing"
  document: "4471-B-drawing.pdf"
  locator: "p2, datum B, 4x mounting holes"
  characteristic: "true position"
  stated_value: "0.002 in max"
requirement_not_locatable: false
```

The sample's `requirement_cited` object has five fields: `source`, `document`, `locator`, `characteristic` and `stated_value`. Together they point to the exact place in the drawing where the violated requirement is stated. Beside the object, `requirement_not_locatable: false` shows that the requirement was found. The precision matters because the contract holds that "An NCR without a cited requirement is not an NCR."